**Why was the refund file never opened?**

*Reading Anthropic's customer service example for the memory tool, I see two XML files in the directory, but only one gets read. Was a step skipped?*

Nothing is missing: the example illustrates on-demand reading. The user asks for help answering a ticket, and two tool calls follow. The first is a `view` of `/memories`, whose result lists `customer_service_guidelines.xml` and `refund_policies.xml`. The second is a `view` of the relevant file, `customer_service_guidelines.xml`.

That file says to address customers by their first name and to use empathetic language. In the example, Claude offers to craft a response based on those guidelines and asks for the ticket details. The refund file's contents stay out of the context window during this exchange. The tool is available on all Claude 4 and later models.